**Q: I enjoyed reading about how Advolve built its ad automation on Claude. Did the founders say where they wanted to take it next?**

Co-founder João Sobreira described three directions in Anthropic's case study. The broad aim, in his words, was "to transform the adtech industry by building a deep tech company through AI," adtech meaning advertising technology. On the technical side, he said Advolve was focused on exploring fine-tuning capabilities to combine Anthropic's models with Advolve's proprietary solutions. He also said Advolve was excited to host joint events with Anthropic in Brazil that would bring together influential companies. These were goals and plans at the time of the case study, not completed projects.